**Rules for the `state` value in the Zoom plugin's OAuth best practices**

The `state` value, which protects an OAuth flow against Cross-Site Request Forgery, has three handling rules in the best practices of the partner-built Zoom plugin (Anthropic's knowledge-work-plugins repository). It should be cryptographically random, not a timestamp or a sequential ID. It should be stored server-side in the session, not in client-side cookies. After verification it should be deleted, so that it is used only once. The plugin's guide shows each step:

```javascript
const state = crypto.randomBytes(16).toString('hex');
req.session.oauthState = state;

if (state === req.session.oauthState) {
  delete req.session.oauthState; // One-time use
}
```